Claude for Outlook, the Claude add-in for Microsoft Outlook, may lose three abilities on old browser versions: searching the mailbox, reading attachments, and changing a draft that is open. This can happen in Outlook on the web with Chrome or Microsoft Edge at version 137 or earlier. Outlook on Windows is affected in the same way when the Microsoft Edge WebView2 Runtime, which Outlook uses to show add-ins, is at version 137 or earlier.